**Claude's planned test question for the Acme support bot**

The Acme Corporation test case in the Claude Cookbook's synthetic test data recipe (August 2024) began with a two-part plan for the customer's question. In the example output of the Python notebook, configured for `claude-sonnet-5-5`, Claude said it would write about returning a product that has an exception in the policy. It would then add a related follow-up that the policy documents only partly cover. The generated question concerned a pair of Acme Anvil Boots that the customer had already worn around the house a few times.